While adding persistent notes to her recipe-development agent on the Claude API, Chiara gets stuck on two questions. She cannot find which beta header to send, and she cannot find the token count at which saving should begin.

Neither setting exists for the memory tool, the feature that lets an agent keep notes outside the context window. Its identifier is `memory_20250818`. It is standalone and needs no beta header. It also has no token threshold: the model itself triggers it by making a tool call, and Chiara's client code carries out that call.

Her confusion comes from the two neighboring features, which work differently. Compaction (`compact_20260112`) uses the beta header `compact-2026-01-12`, and tool clearing (`clear_tool_uses_20250919`) uses `context-management-2025-06-27`. Both of those fire server-side when a token threshold is crossed.